`web_fetch` and `web_search` depend on `allowed_hosts` whenever a Claude Managed Agents (beta) cloud environment uses `limited` networking. A host has to be on that list for the tools to return its content, and listing it opens the host to the sandbox too. Neither `allow_package_managers` nor `allow_mcp_servers` contributes hosts to these tools. With no hosts listed, no call to either tool yields a page or a search result.